Customers of a bike repair shop join video consultations on its website, and some report that the call simply vanished. The shop's developer wants to show a status label and log why a call ended.

In the Zoom Meeting SDK Web Component View, which embeds Zoom meetings in a page, the `connection-change` event covers both needs. The partner-built Zoom plugin's Component View skill in anthropics/knowledge-work-plugins gives four values for `payload.state`: 'Connecting', 'Connected', 'Reconnecting' and 'Closed'. Its example reads the cause from `payload.reason` when the state is 'Closed'.

```javascript
client.on('connection-change', (payload) => {
  console.log('Connection state:', payload.state);

  if (payload.state === 'Closed') {
    console.log('Reason:', payload.reason);
  }
});
```

The developer can drive the label from `payload.state`, which separates a call that is reconnecting from one that has closed, and log `payload.reason` inside the 'Closed' branch.